The `scroll` action belongs to the computer toolset in the Claude Messages API and takes an input of type `ComputerScrollInput`. It scrolls the screen at the (x, y) pixel coordinate given in `coordinate`. When `coordinate` is omitted, scrolling happens at the current cursor position. The action's description carries a warning: "Do NOT use PageUp/PageDown to scroll." This input scrolls at a chosen point:

```json
{
  "scroll_direction": "down",
  "scroll_amount": 3,
  "coordinate": [640, 400]
}
```